**My hook has the retry trap at the top, and further down I have another `trap ... EXIT` for cleanup. Both run, don't they?**

No, the later one replaces the earlier one, so you lose the conversion of failures to the retryable exit 1. For a shell `spawn-runner` hook, which starts on-demand runners in Claude Code self-hosted environments (public beta on Team and Enterprise plans), merge them into one trap. Cleanup commands go directly after `rc=$?;`, and each ends with `|| true;`:

```bash
trap 'rc=$?; your-cleanup-command || true; [ "$rc" -eq 0 ] || [ -n "${PERMANENT:-}" ] || exit 1' EXIT
```

Substitute your own command for `your-cleanup-command`. `PERMANENT` is the variable the hook's `permanent` function sets before exiting 2 on an unfixable error. With the merged trap, cleanup happens on failure and on success, and a cleanup command that fails doesn't determine the hook's exit status.